What a plant user is shown in a reply, and where material is kept, is decided once for all the skills in Claude for Manufacturing. Four rules govern it, covering documents, records, memory and names, and every skill shares them. They are written in one file, `shared/replies.md`, inside the plugin's folder in the anthropics/claude-plugins-official repository on GitHub.